# Checklist: rolling out Claude Code credentials, providers and usage reporting

Work through these items when preparing machines for an organization. "Managed-only" means the key goes solely in the settings the organization deploys.

**Credential**
- Does a command of yours produce the API credential? Configure `apiKeyHelper`, which generates the credential with your own command. Any settings file accepts it.

**Providers and organizations** (all managed-only)
- Limit the API providers a machine may use with `allowedProviders`.
- List, in `allowedAdminConsoleOrgUUIDs`, the Enterprise Admin Console organizations whose settings the machine accepts.
- On a self-hosted runner host that restricts login, set `allowNestedModelAccessUnderForceLogin` if `--nested-model-access` has to be allowed.

**Usage reports**
- Set the organization's default claude.ai Project for usage reports with the managed-only `attributionProjectPolicy`.
- Tell developers about `attributionProject`, which names the claude.ai Project their usage is reported under and can go in a user, project, local or managed file.

**Delivery route**
- Confirm the scope of every additional key on your list. A key marked `Host only` takes effect only when delivered through the `--settings` flag, the Agent SDK's `settings` option, or the SDK's `applyFlagSettings()` method. Plan to pass such keys by one of those three routes.

Sorted by owner, the administrator handles the four managed-only keys, while `apiKeyHelper` and `attributionProject` can be set by either the administrator or a developer.